`$ref` and `$defs` work in schemas for Claude structured outputs, the API feature that holds responses or tool inputs to a JSON schema. So do `anyOf` and `allOf` for combining subschemas, and `enum` and `const` for fixing values.

```json
{
  "type": "object",
  "properties": {
    "kind": {"const": "forecast"},
    "unit": {"$ref": "#/$defs/unit"}
  },
  "additionalProperties": false,
  "$defs": {
    "unit": {"type": "string", "enum": ["celsius", "fahrenheit"]}
  }
}
```

References come with a limit: recursive schemas, in which a definition refers back to itself, are not supported.